# Support reply: "I shrank everything and the Claude API still says 400"

Thanks for the logs from your recipe-scanning app. They show separate problems, and shrinking the photos addressed only the first.

**The 413 is solved.** Your early requests failed with 413 `request_too_large`. That status has two causes: a body over the maximum size, or image data that is too large. Resizing and compressing the photos was the right move. Truncating conversation history or splitting large documents into chunks are the other fixes if it returns.

**Log line `prompt is too long`.** This one is a 400 `invalid_request_error`, a different error from the 413. It means that the input exceeded the model's context window.

**The request with the very high `max_tokens`.** Each model has a limit for `max_tokens`, and a value above it gets a 400. Lower it to what your model allows.

**The request after you lowered it.** You use extended thinking, where `budget_tokens` sets the thinking budget, and you sent `max_tokens` of 4000 beside `budget_tokens` of 6000. Whenever `budget_tokens` >= `max_tokens`, the API returns 400. Reduce the budget below 4000, or raise `max_tokens` above 6000 within the model's limit. If you move to Claude Opus 5.6, Claude Sonnet 5.6, Claude Opus 5.5, Claude Opus 5, Fable 5/5.1/5.2, Opus 4.8 or Opus 4.7, the `budget_tokens` form itself returns 400; send `thinking: {type: "adaptive"}` there.

**The request with your new tool.** An invalid schema in a tool definition is one more validation 400. Correct the schema and resend.